`tool_addition` and `tool_removal` blocks that you append yourself are an alternative to the Anthropic Python SDK tool runner's `add_tools()` and `remove_tools()` methods, which send tool changes as messages under the `inline-tools-2026-09-15` beta. The two approaches shouldn't be mixed for the same tool. For any given tool, choose the runner's methods or your own appended blocks. A tool named `find_free_slots` that you added with `add_tools()`, for example, is removed with `remove_tools()` and not with a `tool_removal` block.